One connection reaches us1.alteryxcloud.com, and another runs on the user's computer. Together they make up the pair of connections bundled in the Alteryx plugin for Claude on the claude.com marketplace. The one pointing at us1.alteryxcloud.com carries the name "Alteryx", while the one running on the user's machine is called "Alteryx Local".